**Cache-read share as a comparison check**

Cache-read share is the portion of an eval variant's tokens that were read from the prompt cache. Comparing it across variants of a Claude application shows whether their cost and latency figures can fairly be set side by side. If one variant ran with a warm cache and another with a cold one, part of the measured difference comes from the order of the runs. Any comparison in which cache-read share differs materially should be flagged as suspect.